A consultant maintains back ends for several clients, and no two use the same language. The gym's booking system runs on PHP, the bike shop's inventory service is in Go, and a new client writes everything in Rust. All three want to accept payments through SumUp, and he needs to know whether one helper can serve every job.

The reference documentation bundled with the SumUp plugin for Claude covers SumUp's server SDKs, the software development kits used from back-end code, for seven platforms: Node.js, Python, Go, Java, PHP, Rust and .NET. All three of his clients' languages are on that list. For each project he asks Claude to help build a SumUp integration on that back end. The plugin's marketplace listing gives a Node.js version of this request: "Add SumUp payment processing to my Node.js backend".